Sailors planning a passage see a checklist of everything their app has passed to the routing agent. The code ticks an item only on its second appearance in the feed, treating the first as "waiting". Typed messages get ticked. Tide data returned by the app's own tool never does.

The two-sighting rule does not hold everywhere in Claude Managed Agents. A `user.message` or `user.interrupt` shows `processed_at` as `null` while queued, then appears again with a timestamp. Three event types skip that queued phase: `user.define_outcome`, `user.custom_tool_result` and `user.tool_result`. They are processed on receipt and echoed back with `processed_at` already populated, so a pending indicator that expects `null` first never clears.

Decide by the field's value, not by counting appearances. In TypeScript, with the app's own callbacks:

```ts
if (event.processed_at == null) onQueued(event.id)
else onProcessed(event.id, event.processed_at)
```

A populated `processed_at` on first sighting means immediately acknowledged.